**Credentials in the Microsoft 365 connector for personal accounts**

Claude's Microsoft 365 connector doesn't see or store passwords for personal Microsoft accounts. The credentials for such a connection are encrypted, and Anthropic's backend infrastructure manages them. Personal accounts include Outlook.com, Hotmail, Live, and MSN accounts, which people can connect on Free, Pro, Max, and Ultra plans; Team and Enterprise plans don't show the personal account option.